**Getting the lesson's text in front of students**

A teacher needs to know how students will obtain an English language arts lesson's anchor text. Copyrighted works receive only a citation (title, author, date, source), with copies supplied by the teacher and a matching notice in chat. Public-domain works travel with the lesson package. Links appear only once confirmed to resolve, and the citation stands alone otherwise. An example reads: *"Ain't I a Woman?" — Sojourner Truth, 1851 — public domain, ships on the student page; full text: https://www.nps.gov/articles/sojourner-truth.htm (confirmed).* This is the Materials line required by `k12-lesson-plan-creation`, a Claude for Teachers skill.